"I don't know" permission is one of the basic hallucination minimization strategies for Claude. The developer states explicitly in the prompt that Claude may admit uncertainty, either with those words or with some other acknowledgment that it cannot be sure. Granting this permission can drastically reduce false information in the output. Hallucinations, meaning factually incorrect or context-inconsistent text, are not fully eliminated by it, so critical facts still call for independent validation.